**User and search tools in the Asana connector**

`get_user` and `get_workspace_users` are the user tools listed for the Asana connector for Claude, a Claude marketplace entry that connects Claude to Asana's Work Graph. One name refers to a user in the singular, and the other refers to the users of a workspace. The connector's tool list also includes a search tool called `search_objects`.